**How to Start Using Coinversa Pulse in Claude**

Coinversa Pulse is a Claude marketplace plugin that brings live trading data from Hyperliquid into Claude. These steps lead from setup to a first set of questions.

**Step 1: Connect and sign in.** The plugin requires a Coinversa account, which is free. The user signs in to that account at the moment of connecting. A new account comes with a 14-day Pro trial.

**Step 2: Know what access is involved.** The plugin's listing states that it has over 100 tools and that every one is read-only. Coinversa says that it never places trades, never touches funds and never asks for wallet keys.

**Step 3: Ask a market question.** The listing offers these prompts as starting points:

- "Are the best traders long or short Bitcoin right now?"
- "Where are the big liquidation clusters on ETH?"
- "What are top traders and whales doing on the S&P 500?"
- "Is gold crowded? Is open interest building into this move?"
- "Who are the most profitable traders this month?"

**Step 4: Look at a single wallet.** Claude can also be asked to profile any Hyperliquid wallet. The profile covers PnL (profit and loss), win rate, the wallet's biggest wins and losses, and drawdown.

**Step 5: Read the answers as data.** The listing carries an explicit warning about how the output should be treated: "Market data and analytics only, not investment advice."